**Q: Does /claude-api prompt-audit only look at system prompts? And what do I get back from it?**

No, it covers more than system prompts. The `/claude-api prompt-audit` skill, part of Anthropic's set of Claude API skills, can flag instructions written for older models in three places: prompts, skills and tool descriptions. What comes back is a set of proposed fixes in the form of a diff, which shows each suggested change against the existing text. Anthropic listed the skill in its October 22, 2026 article "Building agents: When to fold subagents into your main agent loop" as one of four that help with moving a multi-agent system to a single agent loop.